**For a Managed Agents cookbook, I only need the cookbook tag on the agent, not on each session. Correct?**

Correct. The Claude Cookbooks CONTRIBUTING.md asks you to tag Managed Agents with the cookbook name by passing an `anthropic_cookbook` metadata entry on every `client.beta.agents.create` call:

```python
agent = client.beta.agents.create(
    name="cookbook-data-analyst",
    metadata={"anthropic_cookbook": "claude-cookbooks/data-analyst-agent"},
    ...
)
```

The maintainers use this tag to see which cookbooks people run. Sessions inherit the tag from their agent, which means `sessions.create` needs nothing extra. Do keep the word "every" in mind: if your notebook creates more than one agent, each `agents.create` call should carry the metadata.